**Decision record: send the Linked billing beta header only where it's needed (Python)**

*Context.* Our service calls the Claude API for internal jobs and for customers who use Linked billing, which lets a customer's Claude organization pay for our app's usage. The Claude API is the platform listed for the feature, and it is offered there in beta. One proposal attached the beta header to every request.

*Decision.* The header `user-profiles-billing-2026-10-01` is required only on requests that send `billing_policy`. One helper of our own decides:

```python
LINKED_BILLING_BETA = "user-profiles-billing-2026-10-01"

def betas_for(sends_billing_policy: bool) -> list[str]:
    return [LINKED_BILLING_BETA] if sends_billing_policy else []
```

*Reasoning.* Claude Platform OAuth, which Linked billing is part of, is a Beta Service. It is prerelease software whose endpoints, parameters and behavior can change during the beta, and it might not be suitable for production use. Keeping the value in a single constant leaves one place to edit. Use of the service falls under our agreement with Anthropic, such as the Commercial Terms of Service, together with the Service Specific Terms.

*Consequence.* A correct header doesn't guarantee that a request can be billed. A person whose Claude account has no Claude Platform organization is offered **Set up Claude Platform** on the approval page, creates an organization in the Claude Console, and is returned to the approval. Requests billed to that organization fail with `user_profile_not_billable` for as long as it has no billing set up. We report this error as a customer setup step and keep it apart from header mistakes.